**Only thinking and text matter to my program, so I wrote a two-arm match on Claude's `ContentBlock` in Rust. What am I missing?**

A third arm. The Claude API can add content block variants, so a match on `ContentBlock` in the Rust SDK always needs `_ => {}`. With it, the loop that prints thinking and answer separately reads:

```rust
use anthropic::types::messages::ContentBlock;

for block in &message.content {
    match block {
        ContentBlock::Thinking(block) => println!("Thinking: {}", block.thinking),
        ContentBlock::Text(block) => println!("Response: {}", block.text),
        _ => {}
    }
}
```

`message` is the reply from `client.messages().create(...)`. The two variants store their strings in different fields: `block.thinking` for a thinking block and `block.text` for a text block. Listing more variants later does not make the wildcard arm removable.